Suppose that in a third-party deployment, Claude Desktop on 3P, previously saved MCP tool approvals no longer take effect in the Claude tab, even the read-only tools of known connectors prompt, and scheduled tasks reuse nothing that was approved earlier. Meanwhile, hooks and user or project allow rules keep working in Code. That pattern results from the managed-configuration key `mcpPersistentAlwaysAllowEnabled` being off. The scheduled-task part has one exception: such tasks do reuse approvals when `mcpScheduledTaskApprovalLifetimeDays` holds a value of 1 or more.